Genealogy hobbyists want to see why an assistant believes two census entries describe the same person. The Go backend stores Claude's reasoning next to each match, but with Claude Fable 5.2 that column is saved as an empty string every time.

The text is blank because showing it is opt-in. On Fable 5/5.1/5.2, Mythos 5/5.1/5.2, Opus 4.7+ and Sonnet 5+, the display setting of adaptive thinking defaults to omitted, which leaves the thinking text empty. With the Anthropic Go SDK, the request asks for summarized display:

```go
adaptive := anthropic.ThinkingConfigAdaptiveParam{Display: anthropic.ThinkingConfigAdaptiveDisplaySummarized}
params := anthropic.MessageNewParams{
    Model:     "claude-fable-5-2",
    MaxTokens: 16000,
    Thinking:  anthropic.ThinkingConfigParamUnion{OfAdaptive: &adaptive},
    Messages: []anthropic.MessageParam{
        anthropic.NewUserMessage(anthropic.NewTextBlock("Are these two entries the same person?")),
    },
}
```

The backend then reads the `Thinking` field of each `anthropic.ThinkingBlock` in `resp.Content` and saves it.